**Is "Denying Bash also turns off the PowerShell tool" new behavior in Claude Code? I never saw that message on older builds.**

The message is newer than the behavior. Before v2.1.287, Claude Code on Windows with Git Bash installed already turned the PowerShell tool off when you denied the whole Bash tool; it just printed no warning about it.

Where the message appears has shifted too. Before v2.1.305, an interactive session printed it on stderr at startup. From v2.1.305, an interactive session writes it only to the debug log, while non-interactive mode with text output still prints it on stderr. If you want PowerShell on next to a Bash deny rule, set `CLAUDE_CODE_USE_POWERSHELL_TOOL=1`.